Sometimes a PHP program has to hand one particular API key to the Anthropic client instead of relying on `ANTHROPIC_API_KEY`, `ANTHROPIC_AUTH_TOKEN` or an `ant auth login` profile. That situation is the only one the explicit form is intended for, and hardcoding a key for everyday local development is discouraged. The Anthropic PHP SDK takes the key at construction time through the `apiKey` argument of `Anthropic\Client`, as in `new Client(apiKey: 'your-api-key')`.